# How to make an OpenTelemetry endpoint reachable from Claude for M365

Claude for M365, the Claude add-ins for Excel, PowerPoint, Word, and Outlook, can route its audit telemetry to an OpenTelemetry collector that your organization operates. The option is open to Claude Enterprise organizations and to direct-provider deployments on Amazon Bedrock, Google Cloud Vertex AI, Microsoft Foundry, or an LLM gateway.

**1. Accept OTLP over HTTP.** The add-in posts traces to `{your_url}/v1/traces` and log records to `{your_url}/v1/logs`. Constraints of the Office WebView rule out gRPC.

**2. Run the collector yourself.** Exports leave from each user's browser. Managed OTLP ingest endpoints such as Grafana Cloud are built for server-to-server export and generally do not answer the CORS preflights that browsers send before a cross-origin request. Point the add-in at an OpenTelemetry Collector you run, and configure the `cors` block on its OTLP HTTP receiver.

**3. Answer the preflight.** The task pane at `https://pivot.claude.ai` posts directly to your collector, so every export is cross-origin. The response to `OPTIONS` must allow that origin, `Content-Type`, and any headers you configure. With `Authorization` configured, these headers qualify:

```
Access-Control-Allow-Origin: https://pivot.claude.ai
Access-Control-Allow-Headers: Content-Type, Authorization
```

**4. Repeat the origin header.** The `POST` response must return the same `Access-Control-Allow-Origin` header as the preflight.

**5. Forward to your backend.** Let the collector make the authenticated call to the backend. Export headers reach every signed-in user's browser, and with this arrangement no credential needs to appear in them.